Writing prompts for Claude and testing them are taught as separate subjects on Claude Academy. Four writing techniques each get a lesson: be clear and direct, be specific, structure with XML tags, and provide examples. On the testing side, lessons walk through a typical evaluation workflow, test dataset generation, running the evaluation, and two kinds of grading, one model-based and one code-based. Both subjects belong to the course "Building with the Claude API", where the "Prompt evaluation" module comes before the "Prompt engineering techniques" module.